**Q: Claude Tag: the option to connect a different credential is disabled on my channel's page. Bug?**

It's not a bug. Claude Tag, which lets Claude act in your tools from Slack, disables that row when the service's credential can't be changed at that particular workspace or channel. One case is when a channel rule is what brings the service to the channel. Normally, a service Claude already holds a credential for shows **Connect a different** *service* **credential** under **Connect new** on the place's page. When the swap isn't allowed there, the row is unavailable and states the reason, so read the text on the row to see what is holding the credential in place.